An agent version's tool settings and MCP servers are visible in the example response of the Claude API's beta Managed Agents endpoint List Agent Versions. A server appears under `mcp_servers` with a `name`, `"type": "url"` and a `url`. The values `enabled: true` and `permission_policy` `{"type": "always_ask"}` sit in `default_config`, next to an empty `configs` array. That pair of fields belongs to the `tools` entry of type `agent_toolset_20260401`.